**Where to look first: the app or the organization?**

*Q: Never touched this part of Claude before. I was told that our connector review for Continue with Claude "didn't happen." Where would the cause even live?*

There are two places to check, because two cases stop or cancel a connector review request for sign-up from your connector, a beta feature.

- **The OAuth app that your live server uses.** If a change to it started a review, an open request is canceled and its connectors return to **Test link only** or **Not approved**. Request the review again after the app's review ends.
- **The Claude Console organization.** A data setting such as zero data retention, HIPAA readiness, or a customer-managed encryption key means that you can't submit connectors in the Console. Contact Anthropic support instead.